Two kinds of organization have no API access for tasks such as rolling an organization-owned Plugin back to an earlier version: Claude Platform organizations, also called Claude Console organizations, and any organization that has HIPAA readiness enabled. Access is limited to Claude Enterprise organizations. This availability rule belongs to the Plugins API, the API that includes the Update Plugin endpoint at `POST /v1/organizations/plugins/{plugin_id}`.